Jonas, a startup founder, keeps forgetting to run his meeting prep until Monday morning, when it's too late to help. He wants the briefing waiting before the week starts.

A scheduled task in Claude Cowork handles this. He can ask Claude to set one up, or open Scheduled in the sidebar. His request reads:

```
Set up a scheduled task: run /start every Sunday at 5:00pm, create a Week-of-<next-monday> folder under Planning, and write the week-ahead doc and per-meeting agendas there.
```

Here /start is the Productivity plugin skill, customized with his feedback, that writes a context-and-agenda brief per meeting. An example task built this way, named "Week-ahead chief of staff," runs /start against Calendar, Slack, Gmail and Drive every Sunday at 5:00pm and writes the briefing and agendas to a new Week-of folder.